An engineer is adding a Claude agent to an internal deployment dashboard. Colleagues watch the dashboard while the agent works, and he wants tool calls to be able to stop for a person's decision. He would like to set that once for the whole toolset.

The `auto` permission policy in Claude Managed Agents (beta) fits, since a tool call under it can pause for approval. In the PHP SDK (1.0.0 or later) it is set as the agent toolset's default by nesting three builders from `Anthropic\Beta\Agents`:

```php
use Anthropic\Beta\Agents\BetaManagedAgentsAgentToolset20260401Params;
use Anthropic\Beta\Agents\BetaManagedAgentsAgentToolsetDefaultConfigParams;
use Anthropic\Beta\Agents\BetaManagedAgentsAutoPolicy;

$toolset = BetaManagedAgentsAgentToolset20260401Params::with(
    defaultConfig: BetaManagedAgentsAgentToolsetDefaultConfigParams::with(
        permissionPolicy: BetaManagedAgentsAutoPolicy::with(),
    ),
);
```

He places `$toolset` in the `tools` array passed to `$client->beta->agents->create()`. `BetaManagedAgentsAutoPolicy::with()` is called with no arguments, while SDK versions before 1.0.0 require a `type:` argument on most `::with()` calls. His loop over the session's event stream then answers any paused call.